**Q: So I want my Rust MCP tool to give back a nicely readable answer, but I'd also love proper JSON for the same result. Do I have to pick one, or build two tools?**

One tool and one result cover both. In `rmcp`, the Rust SDK for the Model Context Protocol, a `CallToolResult` can carry two channels. Its `content` holds the human-readable text, and its `structured_content` holds JSON that matches the output schema the tool advertises.

```rust
let mut result = CallToolResult::success(vec![ContentBlock::text(text)]);
result.structured_content = Some(value);
```

In this snippet `text` is your formatted `String`, and `value` comes from `serde_json::to_value` applied to your output type. The weather server example fills both channels for its alert and forecast results.